**Clearing every pending message a turn handled**

Samuel's writing assistant keeps a set of unanswered messages and guesses from timestamps which ones a finished turn covered. The TypeScript Agent SDK can tell him directly.

From Agent SDK v0.3.259, `user_message_uuids` lists the `uuid` of every message he sent that Claude Code answered in the turn. Regular messages (those without `isSynthetic: true`) picked up while the turn was running are added to the result's list. Claude Code sets the list on the result and on each reply frame that carries `user_message_uuid`, the single field naming the answered message. The list always contains that single value and holds at most 64 entries.

```typescript
function clearAnswered(
  pending: Set<string>,
  result: { user_message_uuids?: string[] },
) {
  for (const id of result.user_message_uuids ?? []) {
    pending.delete(id);
  }
}
```

Each message needs its optional `uuid` set, since Claude Code echoes only messages that have one.